**Why does a teammate keep talking about input and output rate limits for Claude as if they're two things? I remember the Messages API having one token limit per minute.**

You're remembering the older setup. Until November 20, 2024, the Messages API had a single tokens per minute rate limit. On that date Anthropic replaced it with two: an input tokens per minute limit and an output tokens per minute limit. Input tokens are what you send to Claude, and output tokens are what Claude generates. Because the limits are separate, a job that summarizes long documents weighs mostly on the input limit, while one that writes long text from short prompts weighs mostly on the output limit.